**Tagged Claude to fix a bug, got a reaction, no answer yet. How long does Claude Tag take?**

It depends on the size of the job. Claude Tag answers most questions in a few seconds. A bug fix is one of the bigger tasks, like drafting a doc, and those take longer.

The reaction you saw is most likely the acknowledgment: on bigger tasks Claude lets you know right away that it's on it, often with a quick reaction. It then works in the background and shows its progress, so you don't have to sit and wait. When the work is finished, the result arrives in the same thread and Claude tags you back.